`DIR/round{r}_DONE.md` is the file with which the judge concludes the rounds in `/math-proof:siege`, a skill of Anthropic's math-proof plugin, where DIR is the run directory and r the round number. The judge writes it if and only if the material in hand fully establishes the goal. It holds one line naming where the material does so, and no queries are written alongside it. Otherwise the judge writes between 1 and the round's cap of consecutively numbered query files: `DIR/round{r}_q1.md`, `DIR/round{r}_q2.md` and so on. The DONE file is never written in the same step as a raise of the goal.